Someone who wants an AI assistant to work with files and folders, or to run searches, inside their Kiteworks instance can find a plugin for that purpose in the Claude marketplace. The listing says it makes the connection between assistant and instance securely. That plugin is the Kiteworks MCP Server, where MCP means Model Context Protocol, and its page is claude.com/marketplace/plugins/kiteworks-mcp-server.